A commodity with exactly one approved supplier counts as single source even if no note in its row says so; a row explicitly marked single source counts as well. Because the note alone is not enough, the tally is computed in code from the approved-suppliers table, and the result is raised prominently and ahead of other items. Worst of all is when the sole approved source is the implicated supplier, a finding to be stated before the quote-request package. Claude for Manufacturing's `supplier-quote-request` skill gives Claude these instructions at step 8.